The Anthropic Java SDK rereads a sandbox's OAuth credentials file during the last 30 seconds before the token's `expires_at`, the expiry time stored in that file. The Anthropic SDKs for other languages use a longer window and read the file again in the last 2 minutes. The file in question holds a Linked billing customer's access token, which can bill only that customer. Linked billing is part of Claude Platform OAuth, currently in beta.